**Wait tool: declared once, at thread creation**

The wait tool used with async tools has exactly one place to be declared on a Claude Messages API message thread (beta): the `tools` of the create request, the first request of the thread. Continue requests, which carry only new messages, can't include `tools`, so there is no later chance to add it to that thread.

```python
reply = client.beta.messages.create(
    model="claude-opus-5-6", max_tokens=16000,
    system=SYSTEM,
    tools=TOOLS,  # your tool list, with the wait tool in it
    messages=history + new_messages,
    thread={"type": "create"},
    betas=["message-threads-2026-08-12"],
)
```